"Coverage policy not found" is one row of the Lenient Mode decision table in `rubric.md`, the rules file of the Prior Authorization Review Skill in Anthropic's anthropics/healthcare GitHub repository. The skill validates medical necessity against coverage policies, and this row covers the case where none turns up. Its action is given as "PENDING or continue", and the reason listed is "May need manual policy research". Lenient Mode is the rubric's default policy, and its recommendations are drafts for human review.